Bad news and case weaknesses are meant to reach a law school clinic's client through people, in a set order: the student talks it through with the supervising professor, and afterward the student speaks with the client. Because a status update reports where a case stands and is not strategic advice, choosing what the client hears is listed among the things that the `status` skill does not do. That skill is part of the legal-clinic plugin in Anthropic's claude-for-legal GitHub repository.